`always_allow` is the Claude Managed Agents permission policy under which a tool executes automatically. It is the default for the agent toolset, `agent_toolset_20260401`, and for custom tools, which are the tools your application runs. For a custom tool, the policy means that the call is sent to your application marked `allow`, and your application then carries it out.